**I own our organization, and staff say they don't see the "Claude Design lives here now" banner. Which settings should I check?**

Start with artifacts, which Claude Design in Claude depends on. When they're off for a Team or Enterprise organization, people can't create designs in Claude or move anything, and the banner doesn't appear. Go to Organization settings > Artifacts and review these:

- **Artifacts**, which the rest depend on, defaults to on. With zero data retention for Claude Code, it's off until an owner enables it.
- **Design systems**, under Templates, defaults to on for Team plans and off for Enterprise plans.
- **Design and Slides**, under Templates, default to on.
- **Organization-wide sharing** defaults to on.